Ten minutes or one hour: a federation rule for the Claude API can begin with either lifetime setting, depending on where it was made. An API request that says nothing about lifetime receives the 3,600-second default. The Connect workload wizard in the Claude Console proposes 600 seconds instead, next to a scope of `workspace:developer` in `oauth_scope`, and lets you adjust either value. In both paths of Workload Identity Federation setup, the field concerned is `token_lifetime_seconds`.